**Why an approved call may run against changed files in Claude Managed Agents**

Between the moment a person reviews a tool call and the moment it runs, the files it touches can change. So can the shell's working directory and variables. This happens in Claude Managed Agents sessions created with async tools, where other calls continue while one awaits a decision. Ordering isn't enforced either: allowing a later call lets it start ahead of an earlier one that remains unanswered, and the agent may meanwhile find a different way to the same goal. What the reviewer approves with a `user.tool_confirmation` is the call's input, not the state around it.